A platform engineer at a furniture retailer is rolling out the software that lets Claude reach an internal stock-lookup server. Helm halts and prints a different hash from the one in her command, and she is tempted to paste the printed one in and move on.

She is installing an MCP tunnel in Claude Enterprise, and the message is `chart reference digest mismatch`. The digest in that error comes from the registry, and it can belong to a replaced chart, so she shouldn't adopt it. Instead, she compares two values in her Helm command, the chart version and the digest, against her own records or the MCP tunnel releases list. If both turn out to be correct, the next step is to contact her Anthropic account team.